The `design-handoff` skill, in the design plugin of Anthropic's GitHub repository anthropics/knowledge-work-plugins, has extra instructions that apply only when certain tools are connected. If a design tool is connected, it tells Claude to pull exact measurements, tokens and component specs from Figma, to export assets and to generate a complete spec sheet. If a project tracker is connected, it tells Claude to link the handoff to the implementation ticket and to create sub-tasks for each section of the spec.